Tax season multiplies traffic to an expense-categorizing app, and it has begun bumping into a cap on how many Claude API requests it can make. The founder fears that a higher cap means a higher price per token.

Those caps are rate limits, and they vary by usage tier. The Claude API has three standard tiers:

- **Start:** entry-level limits for getting started
- **Build:** increased limits for growing applications
- **Scale:** the highest standard limits, for production workloads

All standard tiers use the published model prices. Claude Sonnet 5.6, for instance, is $2 per million input tokens and $10 per million output tokens on any of them.

If the app outgrows Scale, or wants a custom pricing arrangement, the route is Anthropic's sales team at https://claude.com/contact-sales.